A developer whose Zoom Meeting SDK for Windows app is failing can begin by asking when the failure happens. An error that Visual Studio reports while compiling counts as a build issue, while a failure in the running program, for example during authentication or a meeting join, counts as a runtime issue. That split opens the troubleshooting checklist shipped with the Zoom plugin, found at `partner-built/zoom-plugin` in the anthropics/knowledge-work-plugins GitHub repository.